**Q: I figured being made Admin on our Claude Enterprise account meant I could switch on integrations and project sharing for everyone. My team keeps asking me to. Am I missing something?**

The Admin role doesn't include those permissions. On Claude Team and Enterprise plans, only Owners and the Primary Owner can:

- enable native integrations
- enable custom integrations
- enable capabilities
- enable public projects
- enable project sharing
- turn on the new version of projects (beta)

Admins and Users can do none of these. To get integrations or project sharing enabled for your team, ask someone who holds the Owner role or your organization's Primary Owner to make the change.